A host that reboots in the middle of a manual token change can lose its ability to reconnect. In Docker Compose deployments of MCP tunnels on Claude Platform (research preview), the exposure lasts from the instant the old token is invalidated until each host holds the replacement in `TUNNEL_TOKEN` and has restarted cloudflared. A cloudflared crash in that interval has the same result as a reboot. The interval opens when someone without programmatic access presses **Rotate token** on the tunnel detail page in the Claude Console, so distribute the new value and restart cloudflared on all hosts without delay.